A gym owner got an AI tool to write some code for a class booking system, then stalled: he had no idea how to run it, put it online, or fix errors spread over several files. Anthropic's case study describes this as the problem Replit set out to solve. AI made writing code faster for developers, but setting up environments, configuring deployments, debugging across files and managing infrastructure stayed out of reach for people with no engineering background. Closing that gap meant building an AI agent that could own an entire development cycle: designing schemas, writing frontend and backend code, testing the result and fixing its own bugs while the user describes the goal in plain English. Such an agent required a model with the reasoning depth to hold a complex project in working memory for hours at a time. Replit chose Claude for that role.